Some shell commands come back from the provider's review without a verdict in Manual mode sessions in the Claude tab of Claude Desktop on 3P, version 19.39161.1 or later. Such a command normally runs, although Claude may refuse when the content of the request, such as excessive length, kept the review from happening. An administrator who wants the user to be asked first sets `Bash` to `"ask"` in `builtinToolPolicy`, the key that governs this case.